Webflow lets its users manage content with Claude. The capability covers three actions on content held in the CMS (content management system): creating it, editing it, and publishing it. These actions can be carried out in bulk and across locales. On the Claude Marketplace, Webflow's listing presents the capability under the heading "Manage content with Claude."